**How widely should a fee or gain/loss rule apply?**

The scope of rules that set fee, gain and loss accounts on Tres Finance follows from the organization's cost basis mode. Organizations tracking inventory by wallet (`by_wallet`) typically get one rule per wallet, where a `wallet` condition sets `fee_account`, `gain_account` and `loss_account`. Those tracking by asset class (`by_asset`) have three options, global (no conditions), per-asset or per-wallet-group, shaped by how the chart of accounts is built, so Claude should ask which applies. These instructions belong to the TRES Finance plugin's tres-erp-rule-suggestions skill.